**Finding out which environments exist**

A developer who wants to see their environments through the Claude API, one page at a time, sends an HTTP GET request to the path `/v1/environments`. Each response holds a batch of environment objects along with a token for the batch that follows. The endpoint belongs to the beta part of the API, and its example calls carry `anthropic-beta: managed-agents-2026-04-01`. This paginated listing method is named List Environments.

```
GET /v1/environments
```